"We can't start until someone hooks up our tools," a copywriter named Maren told her manager. Their launch channel in Slack had no link to Google Drive, the CRM or anything else, and she assumed Claude would be useless there until an admin found time.

With Claude Tag, part of the work needs no setup of that kind. A connection gives a channel access to an outside tool, but channel recaps, drafts and brand voice rules work on Slack content alone. Maren can tag `@Claude` for a recap of the week, ask for a draft from a thread, or save a tone rule today:

```text
@Claude remember for this channel: headlines use sentence case, "sign up" is the verb and "signup" is the noun, and the product is never called a platform.
```

Connections matter for other jobs: answering from policy docs, reading CRM records, and running the queries behind a metrics digest.